When her bot fails to get into a video call, a freelance developer working for an event organizer sees nothing in her logs and cannot tell success from failure. The Zoom plugin's "Session Join Pattern" example for the Zoom Video SDK on Linux handles this with three session event callbacks, which its `BotDelegate` class overrides from `IZoomVideoSDKDelegate`, the SDK's callback interface:

```cpp
virtual void onSessionJoin() override;
virtual void onSessionLeave() override;
virtual void onError(ZoomVideoSDKErrors errorCode, int detailErrorCode) override;
```

The first two take no arguments. In the example, `onSessionJoin()` prints the session name and ID and starts audio, and `onSessionLeave()` logs the departure and marks the bot as no longer running. `onError` receives an error code of type `ZoomVideoSDKErrors` plus an integer detail code, and the example prints both, adding a hint such as "Authentication failed - check JWT token" for `ZoomVideoSDKErrors_Auth_Error`.